Moderators of a game-modding forum have an assistant that loads reported posts through the forum's own function. Those posts are written by strangers and are full of links. The developer wants Claude to read the studio's official rules pages and to leave the strangers' links alone.

Two parameters of the web fetch tool on the Claude API narrow what can be retrieved when data exfiltration is a concern. `allowed_domains` restricts fetches to known safe domains, here the studio's site. `url_sources` can stop client-side tool results from counting as a source of fetchable URLs. That matters because web fetch accepts URLs that appeared earlier in the conversation, and results from tools that the application runs are among the accepted places.

The first parameter controls where a fetch may go, and the second controls where a link may come from. Disabling web fetch entirely is another option.